"Launch a Google Search campaign for my store at $20/day" and "Who has the best ads in my niche?" are the two starter prompts suggested for a Claude plugin that researches competitor ads and runs campaigns from chat. Trying it does not involve managing API keys, and a free tier is included. Both points appear in the Claude marketplace listing for AdWhispr Ads.